**Making the Cowork home screen reflect your organization**

An owner on a Team or Enterprise plan who wants Claude Cowork to show the company's identity should open **Organization settings**, which is where branding is configured. Cowork displays the organization's branding, and its home screen has been redesigned so that it is tailored to the team using it. This capability is called company branding.